**Q: RAG in the Claude Vertex AI course: embeddings only, or more?**

More than embeddings. The "Retrieval Augmented Generation" (RAG) module of the Claude Academy course "Claude with Google Cloud's Vertex AI" starts with an introduction, text chunking strategies and text embeddings. It then presents the full RAG flow and a separate lesson on implementing that flow. The second half goes beyond embeddings, with lessons on BM25 lexical search, a multi-index RAG pipeline, reranking results and contextual retrieval. Like every topic module in the course, it concludes with a quiz.